HIPAA readiness, when a Claude Console organization has it, takes away the option to submit connectors for review in the Console. This applies to sign-up from your connector, the feature in which a dialog box in Claude offers **Continue with Claude** to people who add your connector. An organization with HIPAA readiness contacts Anthropic support instead. The feature belongs to Signing in with Claude, a Beta Service whose endpoints, parameters and behavior can change during the beta.